`/research` is the command included in the Blockworks plugin for Claude. It takes a crypto asset, a protocol or a topic as its subject, researches it with Blockworks data, and writes up the result as a cited brief. The marketplace listing describes it in one line: "Research a crypto asset, protocol or topic with Blockworks data and write a cited brief."